Two versions of a system prompt are being compared for a camping-gear store's advice agent, and the analyst wants the prompt to be the only thing that varies. A reply from a substitute model would spoil the comparison.

On a self-hosted Claude Managed Agents server using `anthropic`, a substitute is possible: by default (except for agents that pin a region), another Claude model can answer a request that a safety classifier declines. Set `inference.model_fallback` to `false` and apply the change, and only the models that the agents name are allowed. The cost is that a declined request now ends the turn with a refusal, the same outcome as on every other provider, so the test harness has to record refusals. If the store later moves to `bedrock`, `vertex`, `foundry`, or `gateway`, remove the setting first, because `anthropic` alone accepts it.